The number of Claude Managed Agents sessions that `cma-dispatcher` provisions at once on Kubernetes follows the warm pool's replicas by default, falling back to 8 if they cannot be read. A fixed cap replaces the default `0` in `-max-concurrent-handoffs` (`CMA_DISPATCHER_MAX_CONCURRENT_HANDOFFS`). Age-based cleanup of suspended sandboxes is off by default. To delete those idle beyond a number of days, put that number in place of `0` in `-retention-days` (`CMA_DISPATCHER_RETENTION_DAYS`).